A freelance developer has her language-tutoring app, built in Unity, successfully entering a live video call. Nothing on screen changes yet when a tutor arrives, and the on/off buttons for her own media do nothing. She asks what the app is supposed to do once it is in.

Two steps follow the join in the Unity lifecycle workflow of the Zoom plugin's Video SDK skill, which is in the partner-built section of the anthropics/knowledge-work-plugins repository. Step 4 is "Start/stop local media via wrapper APIs": the user's own media is controlled through the Unity wrapper, the layer through which the app uses the Zoom Video SDK. Step 5 is "Apply participant/media updates to Unity scene objects": changes in participants and their media are reflected in the objects of the scene.

For her app, the buttons should call the wrapper's APIs, and the tutor's arrival should update the matching scene object.